The dynamic workflow script in self-hosted Claude Managed Agents is the code an agent writes to start many agents and combine their results (dynamic workflows are in beta). It executes inside the server's process, and no other agent-written code does so. An interpreter blocks the script from files, the network, other programs, environment variables, credentials, and other sessions. The interpreter itself has no sandbox around it.